A support lead named Adaeze has tried a few prompts for answering tickets with Claude, and her team keeps disagreeing about whether the drafts are any good. The engineers want to know how much to build on Claude Platform: a single request (one Messages API request and one answer), a workflow of requests ordered by their code, or an agent that picks its own steps.

That choice has to wait until she writes down what a good result looks like. For her tickets, a good reply might be one that answers the customer's question, follows the refund policy, and needs only light edits before it goes out. With that definition written, the team can run the simplest option, the single request, against it and see whether it falls short. The result of that test tells them whether a larger build is needed.